**What affects Claude usage**

Claude usage, the amount counted against your plan's usage limit, is affected by several factors. These include how long and how complex your conversations are, which features you use, which Claude model you are chatting with, and the effort level you have selected. Because of these factors, the number of messages you send is not the only thing that decides how quickly you approach the limit.